**Glossary: terms used in Claude Managed Agents multiagent sessions**

These entries apply to Claude Managed Agents, a beta feature (header `managed-agents-2026-04-01`, which the SDK sets automatically on `client.beta.agents.*` and `client.beta.sessions.*` calls).

**Coordinator.** The agent whose configuration carries the top-level `multiagent` field, of type `multiagent_20261001`. It receives delegation tools automatically and decides when to use them.

**Roster.** The agents a coordinator may delegate to, listed in `subagents.predefined_agents`. The list takes up to 20 entries.

**Roster entry.** One item in that list. An entry describes a kind of worker and does not stand for a single running instance. The coordinator can spawn the same rostered agent many times, so five parallel translators need one translator entry.

**`self`.** The entry `{"type": "self"}`, which lets the coordinator spawn copies of itself. It may appear no more than once. When the coordinator looks over its roster, this entry shows up under the coordinator's own name: a coordinator called "Localization lead" sees "Localization lead". Avoid giving any agent the literal name `self`.

**Child thread.** The context-isolated event stream in which a spawned subagent runs, with its own conversation history. A session holds at most 25 of them, and a thread that has gone idle still counts. This ceiling is what bounds the number of copies spawned from the roster.

**Archiving.** The way to free room under the 25-thread ceiling. A long session that needs further threads archives the ones that have finished.

**Level of delegation.** The depth of the hand-off chain, which is fixed at one. A coordinator delegates to roster members and nesting stops there, so an agent placed on a roster must not have a `multiagent` field in its own configuration.